**Worked example: finishing a catalog job on Claude Platform when some requests are refused**

A retailer generates product descriptions with the Claude API in two ways. Most descriptions are produced by a nightly batch, which is a set of requests submitted together whose results are collected later. Editors also use a conversational tool to rework single descriptions. In both paths a request is sometimes refused, and the team wants a second model to try it.

**The nightly batch.** Once results are available, the job proceeds in three steps:

1. Read through the batch's results and pick out the requests that were refused.
2. Build a second batch that contains those refused requests.
3. Address the second batch to another model and submit it.

The fallback here is simply a follow-up batch.

**The editor tool.** For this path the team handles the refusal on the client side, in its own code:

1. Detect that the request was refused.
2. Send the request to a second model.
3. Keep the conversation on that second model, so the editor's next message goes there too.

**What the team has not used.** These two procedures are half of the four patterns in Claude Platform's refusals and fallback examples. The full set is retrying a refused request on another model in your own code, streaming with server-side fallback, recovering from a rejected fallback credit retry, and retrying refused batch requests in a second batch. Streaming with server-side fallback would become relevant if the editor tool began showing text as it arrives and left the model switch to the server. The recovery pattern would become relevant if the API rejected a credit token on one of the team's retries.